The Jira & Confluence connector in Claude Tag links Claude to an Atlassian Cloud site. In any channel where the connector is on, Claude can read and search Confluence pages, and it can read Jira issues, comment on them, and update them. An admin doesn't set up the two products separately: a single credential serves both Jira and Confluence, provided they are on the same Atlassian site. Self-hosted Atlassian Data Center isn't covered by this entry.